To establish whether a lawyer stands behind the work, privacy-legal setup sorts the day-to-day user into one of three roles. Attorneys, paralegals and privacy ops staff under attorney oversight pick "Lawyer or legal professional." A privacy program manager, a non-lawyer in a data protection officer's (DPO's) office, or a founder who can consult an in-house or outside attorney picks "Non-lawyer with attorney access." Someone handling privacy by themselves picks "Non-lawyer without regular attorney access." The question comes from the `cold-start-interview` skill of the privacy-legal plugin in Anthropic's claude-for-legal GitHub repository.